Per-member claude.ai usage in a Claude Enterprise organization is reported by the Claude API through `GET /v1/organizations/analytics/users` (List User Activity, beta, `read:analytics` scope). In the endpoint's example response, messages and conversations appear as `message_count`, `thinking_message_count` and `distinct_conversation_count`. Connectors use `connectors_used_count` and `distinct_connectors_used_count`, while projects use `distinct_projects_created_count` and `distinct_projects_used_count`. Shared content has `distinct_shared_artifacts_viewed_count` and `shared_conversations_viewed_count`. The rest are `distinct_artifacts_created_count`, `distinct_files_uploaded_count` and `distinct_skills_used_count`. All of them sit inside the object `chat_metrics`.